**How the shape of a new model ID changes its entry**

Whether a new model ID consists of a known model's ID, a hyphen and further text matters on a self-hosted Claude Managed Agents server. An added ID of any other form must declare whether the model accepts `speed: "fast"`, and its model calls use a `max_tokens` of `64000` unless the entry sets a different value. Whatever value is set must stay within the model's output limit. The fields involved are `fast_supported` and `max_tokens`, in the model's `models.settings` entry.